**What do I gain from an "outcome" in Claude Managed Agents that a well-written prompt wouldn't give me?**

Grading and revision. An outcome is a kickoff event, `user.define_outcome`, that carries a description of the deliverable and a rubric, meaning your criteria for it. The harness grades each iteration against that rubric, and the agent revises until it passes. The number of iterations is capped by `max_iterations`, which defaults to 3 and goes up to 20.

Prefer it over `user.message` whenever the session's job is one deliverable that can be checked: an artifact, a report or a PR. The two events are alternatives for starting the session. Send one of them as the kickoff and never both.